**Q: I'm new to evals. My fix for lost thinking blocks changes what Claude Fable 5.1 sees, and we have no test suite. What's the smallest thing I can build?**

Three pieces are enough for a behavior-affecting preserved-thinking fix in the Claude API:

- **Data:** a frozen set of 20-30 real conversations from your captured traffic.
- **Judgment:** whichever per-conversation check is cheapest for your workload, which may be golden outputs to diff against, a short rubric, or an automated checker.
- **Runner:** a tool that replays one configuration and reports the pass rate beside the break share.

Break share is the fraction of conversations in which an edit to earlier content invalidated thinking blocks. Reading both numbers together shows whether the fix kept the reasoning without lowering quality.